Diego maintains an onboarding bot that promotes staff within a workspace and posts a confirmation in the team chat. At present the bot simply repeats the role it asked for, and he would like the message to come from what the server sent back.

The Claude API's Update Workspace Member endpoint, `POST /v1/organizations/workspaces/{workspace_id}/members/{user_id}`, returns a `WorkspaceMember` object. An example 200 response looks like this:

```json
{
  "type": "workspace_member",
  "user_id": "user_01WxYzAbCdEfGhJkMnPqRsTu",
  "workspace_id": "wrkspc_01AbCdEfGhJkLmNpQrStUvWx",
  "workspace_role": "workspace_admin"
}
```

In this example, `type` is `"workspace_member"`, `user_id` and `workspace_id` identify the person and the workspace, and `workspace_role` shows `"workspace_admin"`. Diego's bot can read `workspace_role` from the response and put that value in its confirmation message.